Scope names in the Zoom Meeting tables of the granular OAuth scopes reference, part of the partner-built Zoom plugin for Claude, follow a colon-separated pattern. A name gives a prefix, then an action (`read`, `write`, `update` or `delete`), then a resource, and it may end with an `:admin` or `:master` suffix. The endpoint for creating a meeting shows all three forms:

```
meeting:write:meeting
meeting:write:meeting:admin
meeting:write:meeting:master
```